**Flag or stdin for the `auth` block when I create a grant credential with `ant`? I usually prefer stdin.**

Use the flag. Some `ant` CLI releases drop `scope` from standard input and report no error. For a `wag` credential, the kind used by workload authorization grants (beta) in self-hosted Claude Managed Agents, pass `auth` through `--auth`:

```bash
ant beta:vaults:credentials create \
  --vault-id vlt_011CZkZDLs7fYzm3hXhGLUvx \
  --display-name Tickets \
  --beta managed-agents-2026-04-01,self-hosted-2026-12-01 \
  --auth '{type: wag, mcp_server_url: "https://mcp.example.com/tickets", scope: "tickets:read"}'
```

Read the response afterward, however you sent the request. If the scope or tenant that you sent is missing or `null` there, delete the credential and create it again.